An accounting software company has two agents. One reformats uploaded ledgers and has no reason to go online. The other looks up exchange-rate announcements on a couple of known sites. The developer wants a sensible web setup for each.

For Claude Managed Agents, the guidance is to turn `web_search` and `web_fetch` off with `enabled: false` unless the job needs the web. That settles the ledger agent.

The exchange-rate agent needs the web, so its sites go in two places. They are listed in `allowed_hosts` on the environment, the container template, because `limited` networking applies that list to both tools. They are also listed in the tool's own `allowed_domains`. As an alternative on the tool side, `blocked_domains` shuts particular sites out.

`enabled`, `allowed_domains` and `blocked_domains` all go on the tool's `configs` entry in the agent toolset, while `allowed_hosts` sits in the environment's `networking` block.